# PDF Support in the Claude API

PDF files can be sent straight to Claude through the Claude API, and Claude reads and analyzes them as they are. This makes Claude a practical tool for document processing, the work of pulling useful information out of files such as reports and saved articles.

Developers who have already sent images to Claude will recognize the mechanics. A user message is built from content blocks, which are typed pieces of input such as a text instruction or an attached file. The code for a PDF is nearly identical to the code for an image. What changes in function is the file type specification: the type of the content block and the media type that labels the file.

Claude's handling of a PDF goes beyond simple text extraction and covers four kinds of content:

- **Text.** Claude reads the written content throughout the document.
- **Images and charts.** Pictures and charts embedded in the PDF can be analyzed along with the words around them.
- **Tables.** Claude understands tables and the relationships among the data in them.
- **Structure and formatting.** Claude also understands how the document is organized and formatted.

A Wikipedia article about Earth saved as a three-page PDF illustrates the capability. Given that file and a request for a one-sentence summary, Claude understood the complex content and condensed it into a single sentence.

Since text, visuals, tables and layout all fall within its reach, Claude works essentially as a one-stop solution for extracting information from PDFs. A request can ask for a summary, an analysis of the data or the extraction of specific content.